**Our project's sessions published a few artifacts and wrote files to a teammate's laptop and to our self-hosted runner. Does deleting the project through the Compliance API clean those up as well?**

It doesn't. For a Claude Enterprise project in the new projects experience, the Delete project endpoint leaves both kinds of output in place. Artifacts that the project's sessions published remain after the delete. Files that the sessions left on users' computers or on self-hosted runners remain too. So your published artifacts, the files on the laptop and the files on the runner will all outlast the project, even when the call returns 200. If you want them gone, handle them as separate cleanup work.